Years of tinkering left a job-board's posting rewriter with a shared helper that attaches three randomness knobs to every call, whether or not anyone remembers why. The request it builds for Claude Haiku 4.5 includes `temperature`, `top_p` and `top_k`, known as sampling parameters. The developer moving it to Claude Haiku 5.5 wonders which of the three to keep and what values to pick.

None of them should stay. Messages API requests migrated to Claude Haiku 5.5 should have `temperature`, `top_p` and `top_k` removed, whichever Haiku model the code started on. The change belongs in the shared helper, so that no caller adds them back. A cleaned-up request body looks like this:

```json
{
  "model": "claude-haiku-5-5",
  "max_tokens": 16000,
  "messages": [{ "role": "user", "content": "Rewrite this posting: ..." }]
}
```